# Privacy protections for chats that help improve Claude

Claude Free, Pro and Max are Anthropic's consumer plans. People on these plans can allow their chats, and their coding sessions when they use Claude Code with one of those accounts, to be used to help improve Claude. For data shared this way, Anthropic applies several layers of privacy protection, each aimed at a different part of the problem.

**Identity.** The first layer separates the data from the person who produced it. Anthropic automatically de-links the data from the user ID, such as an email address, and does so before any review takes place.

**Access.** A second layer restricts who can see the material. Only a small number of personnel involved in model training have access to it.

**Content.** De-linking deals with the user ID, while sensitive details can also appear inside the conversation text. Anthropic filters or obfuscates sensitive data with tools and processes derived from its work on privacy-preserving analysis tools, described at anthropic.com/research/clio. Filtering screens sensitive data out, and obfuscating obscures it.

**Output.** The last layer concerns what Claude writes. Anthropic's research in post-training techniques helps minimize the amount of personal data included in Claude's outputs.

Together the four layers address whose data it is, who handles it, what it contains, and what Claude later produces. One exception applies alongside them: a conversation flagged by Anthropic's safety classifiers may still be used to improve internal trust and safety models, detect harmful content, enforce policies, or advance safety research.